**Q: SpotDraft plugin for Claude: read-only, right?**

It isn't. Besides retrieving contract information, the SpotDraft plugin lets Claude take action on contracts. Its listing in the Claude marketplace says Claude can "kick off approvals or send contracts out for signature." Those are two separate actions: starting an approval on a contract, and sending a contract out to be signed. The plugin's tool list includes `create_contract_approvals`, along with `get_contract_approvals` on the retrieval side. Most of the 24 listed tool names do begin with `get_`, but four of them don't: `add_contract_comment`, `create_contract_approvals`, `create_legal_intake` and `delete_legal_intake`.